**A branch appeared on the remote overnight**

Carlos left a `claude --bg` task running and found a pushed branch the next morning. He prefers to write his own commits.

This is deliberate Claude Code behavior. When a background session has changed code in a git worktree that Claude entered, Claude Code instructs Claude to preserve the work before finishing, so that it survives deletion of the session and its worktree. Claude commits without asking and pushes the branch when the repository has a remote. If the task calls for it, Claude also opens a draft pull request, and a `#N` label appears on the session's row in agent view, the research-preview screen opened with `claude agents`.

Carlos's own git instructions take precedence. If the task, `CLAUDE.md` or memory says that he handles committing or pushing himself, Claude leaves git to him.